**A coworker told me to set Claude to Manual for browsing, but I only see "Manually approve." Same thing? And what does it change?**

Same thing. If your message box shows **Chat** and **Cowork**, you have the legacy interface, where Manual is called **Manually approve** and Auto is called **Automatically approve**.

The permission setting in the message box switches between the two. In Manual, Claude asks before acting on a site for the first time, unless you've already allowed that site. In Auto, automated safety checks run before most actions. Some high-risk sites are also blocked. The Claude Desktop built-in browser runs these same safeguards as Claude in Chrome, the extension that lets Claude work in your own Chrome browser.